`temperature`, `top_p` and `top_k` are sampling parameters on the Claude API, and several models refuse them. Including any one of the three in a request to Claude Opus 5.6, Claude Sonnet 5.6, Claude Opus 5.5, Claude Opus 5, Claude Fable 5, Claude Fable 5.1, Claude Fable 5.2, Claude Opus 4.8 or Claude Opus 4.7 produces an HTTP 400 (`invalid_request_error`). A 400 is not retryable, so the request has to change: remove the parameter.